**curl example: chats changed since a date?**

*Need a working Compliance API request for all Claude Enterprise chats updated since June 1, 2025.*

Call List chats organization-wide, sort by `updated_at`, and set a lower bound with `updated_at.gte`:

```bash
curl --fail-with-body -sS -G \
  "https://api.anthropic.com/v1/compliance/apps/chats" \
  -H "x-api-key: $ANTHROPIC_COMPLIANCE_ACCESS_KEY" \
  -H "anthropic-version: 2026-10-21" \
  --data-urlencode "order_by=updated_at" \
  --data-urlencode "updated_at.gte=2025-06-01T00:00:00Z" \
  --data-urlencode "limit=100"
```

The environment variable holds a Compliance Access Key with the `read:compliance_user_data` scope. Keep `order_by=updated_at` in the request, because an `updated_at.*` bound has to match the sort key. No `user_ids[]` value is passed, so the results cover every chat the key covers. The response contains chat metadata only.